A developer building a travel assistant lets Claude call a flight-search function while the reply arrives piece by piece. His code tries to decode each incoming piece as JSON and crashes, because the pieces are fragments with unclosed braces.

That is how tool use streams in the Claude API. As a reference answer in the Claude Cookbook's retrieval augmented generation guide (July 2, 2024) described it, tool use content blocks are sent as partial JSON strings in `content_block_delta` events, so the client has to assemble them first.

The fix has three steps:

1. Append the partial JSON string from each `content_block_delta` event to a buffer.
2. Wait for the `content_block_stop` event.
3. Parse the complete JSON at that point, using Pydantic or the helpers in the SDK.

Only after the third step does he pass the arguments to his flight-search function.